Why does a tunnel command point at `http://localhost:8080` when the proxy runs in a separate container? In the Docker Compose quickstart for MCP tunnels on Claude Platform (research preview), the container running that command takes its network mode from the `mcp-proxy` service, so its localhost address on port 8080 lands on the proxy. The tunnel's token is not written into the file: only the variable name `TUNNEL_TOKEN` is listed, and the value comes from the environment.

```yaml
    command: tunnel --no-autoupdate run --url http://localhost:8080
    environment:
      - TUNNEL_TOKEN
    network_mode: "service:mcp-proxy"
```

These lines configure the `cloudflared` service, built on the image `cloudflare/cloudflared`.